**Q: We're pinned to an older release of the Anthropic Go SDK. Must we upgrade before we can name Claude Opus 5.6 in a request?**

Naming the model doesn't require an upgrade. In the Claude API Go SDK, `anthropic.Model` is an alias for `string`, so the `Model` field takes the model's plain id:

```go
params := anthropic.MessageNewParams{
    Model:     "claude-opus-5-6",
    MaxTokens: 16000,
    Messages: []anthropic.MessageParam{
        anthropic.NewUserMessage(anthropic.NewTextBlock("Name three sorting algorithms.")),
    },
}
```

The string id works for every model on every SDK version. Your pinned release may lack a typed `anthropic.ModelClaude*` constant for Claude Opus 5.6, because those constants lag model launches, but writing `"claude-opus-5-6"` directly doesn't depend on one.